Jonas, a support engineer, opens the Active Sessions list in the MCP Inspector web client, which shows every connection the backend holds. Four rows name the same stdio server, and he must work out which one crashed and which one he is using.

The status of each row tells him:

| Status | Meaning |
| - | - |
| **This tab** | The session his current tab uses; it also shows **Attached**. |
| **Attached** | A tab is connected to the session right now. |
| **Detached** | No tab is attached; events queue until a tab reattaches or the backend closes the session. |
| **Closed** | The transport has died, for example because a stdio server process exited or crashed. |

The crashed server is the row marked Closed. His own is marked This tab. A row showing only Attached belongs to another open tab.